A developer who needs to send text, images, or both to a model built for high-volume work and get text back can use Claude Haiku 5.5, whose Claude API ID is `claude-haiku-5-5`. Two limits frame such requests. On the synchronous Messages API, a response can run to at most 128K tokens, and the model's context window holds 1M tokens.